**Q: Skills or Projects in Claude: which one should I pick? I'm running a campaign over several weeks and everything has to follow our brand guidelines.**

Use both, because they cover different needs. Skills are the choice for repeatable procedures you want Claude to apply automatically, such as brand guidelines, an analysis framework or a report format. Projects are workspaces for work that needs accumulated context, such as a product launch, a research project or an ongoing campaign.

In your case, keep the campaign's documents and conversation history in a Project and put the brand guidelines in a skill. Combining them fits work that benefits from both persistent context and standardized procedures. Skills require the Code execution and file creation setting to be on.